`client.ready` is an awaitable on the TypeScript `AnthropicGoogleCloud` client from `@anthropic-ai/google-cloud-sdk`, the SDK for Claude Models on Google Cloud (Anthropic managed). It matters when the GCP project is resolved lazily from Google credentials, which happens when no `project` option, `ANTHROPIC_GOOGLE_CLOUD_PROJECT` variable or `baseURL` is given. Awaiting it makes the client fail fast on misconfiguration rather than waiting for the first request.

```ts
const client = new AnthropicGoogleCloud({ workspaceId: 'wrkspc_...' });
await client.ready;
```